An agent that acts, waits for a new picture of the screen, and then acts again spends time on every round. On Claude Platform this is the typical rhythm of desktop control: after a batch of mouse and keyboard actions, Claude usually has to see an updated screenshot. That makes the computer use tool the slowest option despite being the most general, so a developer whose task can be handled by a more specific tool should pick that tool first.